When a caller wants a single one of Anthropic's review notices instead of a list of them, the beta Compliance API offers a lookup by identifier. The caller substitutes the notice's ID for `{notice_id}` in this path and sends a GET request:

```
GET /v1/compliance/review/notices/{notice_id}
```

Anthropic's API reference names this operation Get Review Notice and describes it as "Read one review notice."